**Which Claude Managed Agents events tell a client that the session has work again, and which mean pending calls can be discarded?**

Anthropic's TypeScript reference custom tool loop keeps a `done` flag that a finished turn sets to true. Three events switch it back off, and two empty the `calls` map of pending tool calls:

```typescript
case "session.status_running":
case "user.message":
case "user.define_outcome":
  done = false;
  break;
case "session.status_terminated":
case "session.deleted":
  calls.clear();
  break;
```

The reset matters because the loop replays the whole history on each connection. A second or third turn's `user.message` cancels the `done` left by an earlier finished turn, so the loop keeps going instead of exiting on old news. Termination or deletion of the session clears whatever calls were still pending.